A 400 error from the Claude API after you add the web search tool or alter a tool definition mid-conversation can come from returning thinking blocks that are no longer valid. Rewriting the system prompt or an earlier message has the same consequence for thinking blocks following the edit. The fix is to append a message that changes the tools or instructions. This behavior applies to Claude models with preserved thinking.